Generating a presentation from scratch and iterating on the content and design of slides were the two main uses that won over early users of one generative AI app, according to Anthropic's customer story. The app reached the public in March 2023, introduced by a launch video that went viral in a short time. It was Gamma, the AI-powered presentation platform co-founded by Jon Noronha, Grant Lee and James Fox.